`inferenceBedrockAwsCliPath` is a managed configuration key for third-party (3P) deployments of Claude Desktop that sets the absolute path of the AWS CLI. It was added in v1.13576.0 on 2026-06-16. The key fixed a failure of `aws sso login` that occurred when the app was launched from Finder on macOS and the CLI was not on the default search path.